`jq -r '.text // empty'` prints the agent's reply in the interactive session loop of Anthropic's `ant` CLI (`ant` 2.14.1 or later plus `jq`) for a Claude Managed Agents session (beta). It runs in the `agent.message` branch. The surrounding `while` reads the stream's file descriptor line by line, and `case` branches on each event's `type`:

```sh
exec {stream}< <(ant beta:sessions:events stream --session-id "$SID" \
  --transform '{type,text:content.#(type=="text").text,err:error.message}' --format jsonl)
# pause, then send the kickoff message
while IFS= read -r -u "$stream" event; do
  case $(jq -r .type <<<"$event") in
    session.status_idle|session.status_terminated) break ;;
    agent.message) jq -r '.text // empty' <<<"$event" ;;
  esac
done
```